**Where the corporate-legal plugin keeps matter data: a file reference**

The `matter-workspace` skill in Anthropic's claude-for-legal repository separates clients and engagements (called matters) by giving each its own folder. Everything sits beneath `~/.claude/plugins/config/claude-for-legal/corporate-legal/matters/`, and each folder takes the matter's slug as its name. Slugs are lowercase and hyphenated, for example `acme-msa-2026` or `vendor-xyz-nda`.

| Path under `matters/` | Contents |
|---|---|
| `<slug>/matter.md` | Client, counterparty, matter type, key facts, overrides |
| `<slug>/history.md` | Dated log of events, decisions, drafts and reviews |
| `<slug>/notes.md` | Free-form working notes |
| `<slug>/outputs/` | Skill outputs for the matter (optional subfolder) |
| `_archived/<slug>/` | A closed matter, readable but not active |

**The active matter is not recorded in these folders.** It lives one level up, in the practice-level CLAUDE.md, on the `Active matter:` line under `## Matter workspaces`. That line is the single source of truth, and no separate state file exists. The `switch` subcommand edits the line. The `none` subcommand sets it to `none — practice-level context only`.

**The archive folder preserves closed work.** Running `/corporate-legal:matter-workspace close <slug>` moves the matter's folder to `matters/_archived/<slug>/` and logs the close date in `history.md`. Nothing is deleted, and the skill gives retention and conflicts purposes as the reason that closed matters stay readable.

**Both locations count when naming a new matter.** Before creating one, Claude is instructed to confirm that the slug is absent from `matters/<slug>/` and from `matters/_archived/<slug>/`. A slug found in either place leads to a request for a different one.